**Must I resend the text when relocating a memory?**

*Hi there! I'd like to park last quarter's formatting rules somewhere out of the way in our Managed Agents memory store. Do I download the file, then upload it again under the new name? I'm using Python.*

No download is needed. A memory (one text file in the store, addressed by `path`) is renamed or moved with `memories.update` and a new `path`, and you can leave out `content` altogether:

```python
client.beta.memory_stores.memories.update(
    mem.id,
    memory_store_id=store.id,
    path="/archive/2026_q1_formatting.md",
)
```

The first argument is the memory's `mem_...` ID. The destination has to be free: if another memory already sits there, the call returns `409 memory_path_conflict_error`. Memory stores in Claude Managed Agents are in public beta, and the SDK sends the `agent-memory-2026-07-22` header for you.